`anthropic_telemetry_destination` is a data source in Anthropic's Terraform provider, which is in public beta and is installed from the official source address `anthropics/anthropic`. The data source reads one OpenTelemetry destination. Such a destination is made of four things: an OTLP/HTTP endpoint, the request headers that go with every delivery to that endpoint, a setting for what the exported spans contain, and the set of workspaces it covers.

```hcl
source = "anthropics/anthropic"
```